Token counting through `/v1/messages/count_tokens` gives no effect to `billing_policy`. On the Claude API, that field is part of Linked billing, the beta Claude Platform OAuth feature that lets a linked customer's organization pay for Claude usage in your product. When the request has the `user-profiles-billing-2026-10-01` beta header, the token counting endpoint accepts the field and ignores it. Whatever the field says about who pays has no effect on the counting request.